**Letting Claude see a running web app without a manual description**

Switching to a browser and typing out for Claude what the page looks like is a step that Anthropic set out to remove on February 20, 2026. In the workflow released that day, the development server is started from the desktop app and the running app appears inside the same interface. Claude can then look at the webapp UI itself, read what the console logs report, catch errors and continue iterating. This is the running-app preview in Claude Code on desktop.